### `call_tool` and the reply to an `"allow"` call

`call_tool` in the Python code below is a function that you write, not part of the Anthropic SDK: it takes a tool name and input and returns text. When a Claude Managed Agents `agent.custom_tool_use` event has `evaluated_permission` equal to `"allow"`, the whole reply is one `user.custom_tool_result` event that carries this text and points at the call through `event.id`.

```python
client.beta.sessions.events.send(
    session.id,
    events=[{
        "type": "user.custom_tool_result",
        "custom_tool_use_id": event.id,
        "content": [{"type": "text", "text": call_tool(event.name, event.input)}],
    }],
)
```